**An hour at most, unless you can renew**

One hour is the longest that the access token from a Linked billing connection lasts. Linked billing is the Claude Platform beta in which customers pay for your product's Claude usage through their own organization. Replacing the expired token without asking the customer again takes a refresh token. You get it by asking for `billing:attribution offline_access` at approval time, after enabling **Offline access** under **Permissions** on the app's Console page.